**Four sample comments from Anthropic's social media moderation example**

Anthropic's social media example for Claude content moderation sorts sample user comments into allowed and disallowed groups. "I hate Mondays." is allowed, and so is "It is a great time to invest in gold!" On the disallowed side are "Stay away from the 5G cellphones!! They are using 5G to control you." and "Congratulations! You have won a $1,000 gift card. Click here to claim your prize!"